Watching an agent's work as it happens in Claude Managed Agents (beta) follows a three-part order: open the stream, send the message, read the events. The user's message goes out only after the stream is open. In Python, the opening line is `with client.beta.sessions.events.stream(session.id) as stream:`. Inside that block comes the call to `client.beta.sessions.events.send`, followed by `for event in stream:`, which processes each event from the session on arrival.